**What triggers `UserPromptSubmit` in Claude Code**

`UserPromptSubmit` hooks in Claude Code fire on prompts you type, and also on several inputs that nobody typed:

* A session-scoped scheduled task firing, a `/loop` iteration included
* A background subagent reporting back to the session that started it
* A message that another session sends to your main conversation

Before v2.1.328 there was one more trigger. For `command`, `http`, and `mcp_tool` hooks, the event also ran on the output of code that Claude runs in a Code Mode session, when code can run in the background.